The `content-creation` skill in Anthropic's marketing plugin advises that LinkedIn posts be professional but human and use paragraph breaks for readability. It says personal stories and lessons perform well there and calls 1,300 characters the sweet spot before "see more". For Twitter/X, the skill's advice is to be concise and punchy, start with strong opening words, use threads for longer narratives and engage with replies.